Mei has an empty Node.js project and a week to deliver a service for her university's IT office. It must respond to Zoom events and take actions in Zoom, and she needs an order of work.

The "Rivet Event-Driven API Orchestrator" guide in the Zoom plugin, a partner-built plugin for Claude, gives a high-level flow for a backend built with Rivet:

1. Instantiate one or more Rivet module clients.
2. Register webhook event handlers.
3. Start the receiver(s) and expose the `/zoom/events` endpoint(s).
4. Call typed endpoint wrappers from the event handlers.
5. Persist state and tokens, and return user-visible results.

In this order, handlers are registered before receivers start. The API calls are made from inside the handlers, which is how the service combines event handling with Zoom REST API actions. Mei can turn each of the five steps into a task.